# Choosing `event_deltas[]` values for a Bedrock thread stream

The Stream Session Thread Events endpoint (Claude API, Managed Agents beta on Amazon Bedrock) has one query parameter, `event_deltas[]`, and it is optional. Setting it makes that connection also receive deltas, named `event_start` and `event_delta`, which preview an event while it is still being produced and before the event itself arrives.

The parameter is an array of `BetaManagedAgentsBedrockDeltaType`, which has two values. The right choice depends on what the application needs to show early.

| Need | Setting | What the connection gains |
|---|---|---|
| Finished events are enough | Leave the parameter out | No previews |
| Display the reply as it is written | `agent.message` | `content_delta` fragments of the message |
| Indicate that the agent is thinking | `agent.thinking` | A start signal only |
| Both of the above | Both values | Both kinds of preview |

To ask for both, repeat the parameter:

```
?event_deltas[]=agent.message&event_deltas[]=agent.thinking
```

## Limits to weigh first

Previews are opt-in per event type. A connection that lists only `agent.message` gets no preview for `agent.thinking`, and the reverse holds too.

The thinking preview is start-only. It says that the agent has begun extended thinking, and the `agent.thinking` event itself marks the conclusion. It suits a status indicator rather than a scrolling text view.

All deltas are best-effort. The final event, when one is produced, carries the complete content, so that event is the one to rely on for the full text.